The note-body fetch in the lead-triage skill of Anthropic's small-business plugin runs in stages so that it does not flood the HubSpot API. Every lead first gets a provisional score without the note-keyword signal. Notes are then fetched for the top ~25 leads by that score, or for every lead with `num_notes` > 0 when fewer than 25 have notes, one page per lead, most recent first. Leads with an urgency keyword hit are re-scored with +15. Claude is told to state in the caveats when notes existed but went unfetched, rather than claiming they contained nothing.